# Lab Exercise: A Dataset Goes In, a Chart Comes Out (Claude Files API with Code Execution)

**Goal.** Trace which Files API operation handles each stage when Claude's code execution tool turns a dataset into a chart. This pairing is where the Files API is especially helpful: it supplies inputs such as datasets and documents, and it lets you download outputs such as charts.

**Stage 1: upload.** Practice the call in the Python SDK with a PDF, where `client` is the SDK client. The tuple lists a filename, a binary file handle and a MIME type, and `uploaded.id` holds the new file's ID.

```python
uploaded = client.files.upload(
    file=("document.pdf", open("/path/to/document.pdf", "rb"), "application/pdf"),
)
file_id = uploaded.id
```

**Stage 2: reference.** A Messages API request points at the stored file through its `file_id`. Three content block types accept one: `document`, `image` and `container_upload`. A dataset bound for the code execution tool goes in a `container_upload` block.

**Stage 3: download.** The chart was produced by the code execution tool, so it can be downloaded. Files that skills create qualify too.

**Stage 4: manage.** List, retrieve and delete operations cover the stored files afterward.

**Check your understanding.** Can the same download operation return the original dataset? It cannot. Your own uploads carry `downloadable: false`, and only the output of skills or the code execution tool can be downloaded.